The session page in the console of a self-hosted Claude Managed Agents server gives you a browser view of one session. It updates as the agent works, and it lets you send the agent a message. Beyond viewing sessions, the console can also be used to create agents and start sessions. Signing in to it requires single sign-on.